The response to a cancel call in Claude's Message Batches API is the batch object itself, captured mid-cancellation. An example:

```json
{
  "id": "msgbatch_013Zva2CMHLNnXjNJJKqJ2EF",
  "type": "message_batch",
  "processing_status": "canceling",
  "request_counts": {
    "processing": 2,
    "succeeded": 0,
    "errored": 0,
    "canceled": 0,
    "expired": 0
  },
  "ended_at": null,
  "created_at": "2024-09-24T18:37:24.100435Z",
  "expires_at": "2024-09-25T18:37:24.100435Z",
  "cancel_initiated_at": "2024-09-24T18:39:03.114875Z",
  "results_url": null
}
```

In it, the status is `canceling` and `cancel_initiated_at` holds a timestamp. Both `ended_at` and `results_url` remain `null`, and the two requests are still counted under `processing` in `request_counts`.